Viewers of an online pottery workshop complain that the picture is blurry and choppy, and Kenji, who supports the web app, wants numbers instead of impressions. The Zoom Video SDK for Web supplies them through `video-statistic-data-change`, whose payload provides `data` and `type`. Inside `data` are `fps`, `width`, `height`, `bitrate` and `avg_loss`, which is packet loss. The `data.encoding` flag gives the direction: true for sent video, false for received video. The event-handling guide in the Zoom plugin for Claude logs the figures like this:

```javascript
client.on('video-statistic-data-change', (payload) => {
  const { data, type } = payload;
  // data.encoding: true=send, false=receive
  console.log('Video stats:', {
    fps: data.fps,
    resolution: `${data.width}x${data.height}`,
    bitrate: data.bitrate,
    packetLoss: data.avg_loss,
  });
});
```

Checking `data.encoding` tells Kenji whether a poor reading describes outgoing or incoming video.